**Q: My Claude Managed Agents workflow run ended with `result.type` set to `completed`. That means the job succeeded, right?**

Not necessarily. In Managed Agents dynamic workflows (beta, header `managed-agents-2026-04-01`), `completed` on the `workflow_run.status_ended` event only says that the workflow finished. It is no sign that the work passed.

Branch on `result.type` before reading anything else in the event:

- `completed`: the workflow finished.
- `stopped`: either the agent stopped the run or the session was archived. The event doesn't tell you which.
- `error`: the run couldn't finish.

Include a default branch as well. The set of `result.type` values can grow, so handle one you don't recognize as a run that ended some other way.